Anthropic's guide to the anatomy of effective commerce agents lists two implementation details for prompt caching. First, skills (procedures the agent learns as needed) should be loaded as tool results and not appended to the system prompt, so that the skill body lands in the conversation prefix and is cached with it. Second, because a request allows a limited number of cache breakpoints, the newest breakpoint should move to the end of each user turn. Each round then reads the accumulated history from cache, including long tool results such as search responses.